# Self-check: four scenarios on Anthropic SDK tracing support

In each scenario, "SDK tracing" refers to the OpenTelemetry spans that the Anthropic SDK emits in your application. Decide before reading the answer.

**Scenario A.** A TypeScript team uses Claude Models on Google Cloud (Google managed) and wants SDK traces for Managed Agents.

*Answer:* That offering lists SDK tracing for the Messages API alone. Its counterpart, Claude Models on Google Cloud (Anthropic managed), supports both the Messages API and Managed Agents.

**Scenario B.** An architect writes, "All AWS options for Claude have the same SDK tracing coverage."

*Answer:* The statement is wrong. Claude Platform on AWS covers Managed Agents as well as the Messages API. Amazon Bedrock and Amazon Bedrock (bedrock-runtime) list only the Messages API. The statement holds only if it's narrowed to Messages API traffic.

**Scenario C.** A Go program on Claude Platform on AWS runs the environment worker in a Managed Agents self-hosted sandbox, an arrangement in which your sandbox executes the agent's tools. Where do the tool spans come from?

*Answer:* The Go SDK produces them, not the API. The environment worker in the Python, TypeScript, and Go SDKs traces the tools it runs. Two conditions apply: SDK tracing must be set up in the process that runs the worker, and the sandbox must be allowed to reach your observability platform or OpenTelemetry Collector over the network.

**Scenario D.** A Python developer on the Claude API runs this call and asks whether changing the model to `claude-sonnet-4-6` would end tracing support.

```python
message = client.messages.create(
    model="claude-opus-5-6",
    max_tokens=1024,
    messages=[{"role": "user", "content": "Hello, Claude"}],
)
```

*Answer:* It wouldn't. SDK tracing has no model restriction, so `claude-sonnet-4-6` is supported just as `claude-opus-5-6` is.